**`cache_control` on a system block: caching a large document**

`cache_control` marks a breakpoint where the Claude Messages API caches the prompt prefix. To cache a long document, pass `system` as a list of text blocks: instructions first, then the document in a final block with the breakpoint. The whole system message becomes the cached prefix, and the user's question remains uncached. In Python:

```python
client = anthropic.Anthropic()

response = client.messages.create(
    model="claude-opus-5-6",
    max_tokens=1024,
    system=[
        {
            "type": "text",
            "text": "You are an AI assistant tasked with analyzing legal documents.",
        },
        {
            "type": "text",
            "text": "Here is the full text of a complex legal agreement: [Insert full text of a 50-page legal agreement here]",
            "cache_control": {"type": "ephemeral"},
        },
    ],
    messages=[
        {
            "role": "user",
            "content": "What are the key terms and conditions in this agreement?",
        }
    ],
)
```